# Launch checklist: Claude Fable 5.2 on Claude in Microsoft Foundry

Work through these items before sending production traffic to Claude Fable 5.2 on Microsoft Foundry. Each one covers a setting that varies by platform.

**1. Pick the right model ID if you want fast mode.** Foundry offers fast mode for Claude Fable 5.2 on deployments hosted on Anthropic, and it gives fast mode a model ID of its own: `claude-fable-5-2-fast`. Confirm that Anthropic hosts your deployment before you plan around it.

**2. Note where else fast mode runs.** If the same application also runs elsewhere, Claude Fable 5.2 has fast mode in Messages API requests on the Claude API, Claude Models on Google Cloud (Anthropic managed), and Claude Models on Google Cloud (Google managed). Claude Mythos 5.2 has fast mode in Messages API requests as well, with its own list of platforms.

**3. Declare computer use through the toolset.** On Foundry, Claude Fable 5.2 and Claude Mythos 5.2 need `computer_toolset_20260801`. A request that declares the earlier `computer_20251124` tool is rejected with a 400 `invalid_request_error`. Amazon Bedrock is the only platform where these two models still accept the earlier tool, through an InvokeModel request with `computer-use-2025-11-24` in the body's `anthropic_beta` array, so configuration copied from a Bedrock integration may fail here.

**4. Send the right header for tool changes during a conversation.** Mid-conversation tool changes, a beta feature, let you add or remove tools in a `role: "system"` message. On Microsoft Foundry the beta header is `inline-tools-2026-09-15`, the same one used on the Claude API, Claude Platform on AWS, and Claude Models on Google Cloud (Anthropic managed). A different header, `mid-conversation-tool-changes-2026-07-01`, works for changes that name a tool by reference, and only on the platforms that support it, so check for Foundry support before relying on it.